Receiving an identical 404 from Anthropic's Compliance API whether or not a key is attached suggests that the key belongs to a type the API does not take. The body is `not_found_error` with only `Not found` as its message on most endpoints, while the Security posture and organization settings endpoints answer 401 `authentication_error` in the same situation. One key type that produces this result begins with `sk-ant-api03-`, and it is the Developer API key.